**Q: Playground works, Claude Code doesn't, same organization. All we have in there are the credits from my Ultra plan. Bug?**

That is expected behavior. The monthly API credits included with Claude Max, Ultra, and Team plans cover the Claude API, Claude Managed Agents, the Claude Agent SDK, and the playground in the Claude Console. Claude Code isn't on that list.

When those credits are the only ones an organization holds and it sends a request they don't cover, such as a Claude Code session, Claude Code shows:

```text
Credit balance too low · Add funds: https://platform.claude.com/spending/billing
```

The message can therefore appear while your plan credits are still unspent. The link in it leads to the Console Billing page, where you can add funds by purchasing credits.